Catching malicious content in a third-party skill or plugin before it can run in an organization is the aim of an automatic check available on Claude Enterprise plans. Two actions trigger it: uploading a skill or plugin, and editing one. Anthropic calls the check one layer of protection and advises people to keep installing only from sources they trust. The feature, introduced in beta on August 6, 2026, is skill and plugin security scanning.